Why is refreshing an idle cache entry worthwhile on Claude Fable 5.2 and 5.1 and Claude Mythos 5.2 and 5.1? A hit on those models costs almost nothing, so losing the entry is far costlier by comparison. The figure behind this is the prompt cache read multiplier: 0.025x base input price on those four models, against 0.05x on Claude Opus 5.6 and 5.5 and Claude Sonnet 5.6 and 5.5, and 0.1x on the remaining models.